**Code review: a team's notes for checking plugin changes**

A team that uses Claude Code on Amazon Bedrock proposed these contributor notes for its plugin:

```bash
# Run from the plugin root, in any shell, before merging.
# Local test, no cost. Any git version is fine.
claude plugin eval .
```

**The tool fits the goal.** `claude plugin eval` is meant for authors of a working plugin or skill and for teams that gate plugin changes in CI. It measures how reliably the plugin leads Claude to the right outcome, catches regressions, and compares results against no plugin. The notes should also say to rerun it when a new model is released, since regressions can appear then too.

**"Any shell" is wrong for this team.** Each eval run inherits its provider variables from the shell that started the command. On Amazon Bedrock, that shell must export the same variables as normal sessions. The rule also holds for Google Cloud's Agent Platform and Microsoft Foundry.

**"No cost" is wrong.** Eval runs, judge-scored graders and `claude plugin eval init` all call the model with the contributor's usual credentials and provider, and the calls count against plan usage limits or the API bill. Any cost shown in the output is an estimate at list price.

**"Any git version" is wrong.** An installed git older than 2.31 stops the command before the first case. Only the absence of git is exempt.

Suggested replacement:

```bash
# From the plugin root, in a shell exporting your usual Bedrock variables.
# Makes real model calls. Needs Claude Code v2.1.269+ and Git 2.31+ if git is installed.
git --version
claude plugin eval .
```